**Q: Everything at my company runs on Kubernetes, so naturally I'd love to keep it that way. How do we deploy an MCP tunnel for Claude Enterprise there, and how will we know it works?**

Use the Helm setup, which deploys MCP tunnels on Kubernetes. Testing a tool call is part of that setup, so follow it through the test.

Verify the release before you install. Anthropic's release workflow signs the Helm chart and the two images, `tunnel-gateway` (the proxy) and `tunnel-client`, but Helm and Argo CD don't check the signatures. Take the chart version and the three digests from the MCP tunnel releases page rather than the registry, because older signed releases pass the signature check too. The setup guide is at https://platform.claude.com/docs/en/agents-and-tools/mcp-tunnels/claude-enterprise/setup.